**Am I right that Claude can actually update our HubSpot deals through Claap, and isn't limited to looking things up?**

Correct: the Claap plugin in the Claude marketplace can act as well as read. Through it, Claude can create AI fields and views, update contacts, and move a deal's stage, amount or owner. AI fields are the structured fields into which Claap labels customer signals from calls and emails. Claap's listing describes these actions as "written straight through to your connected HubSpot." A request to change a deal's stage therefore reaches the HubSpot account that the user has connected.